**Q: Does the token count include my system prompt and tools, or just the chat messages?**

All three are included. The Claude API's beta `POST /v1/messages/count_tokens` endpoint returns a `BetaMessageTokensCount` object, and its `input_tokens` field is a single number: the total tokens across the list of messages, the system prompt, and the tools that you provided. The endpoint gives you this total without creating a Message. A successful response looks like this:

```json
{
  "context_management": {
    "original_input_tokens": 0
  },
  "input_tokens": 2095
}
```

Read `input_tokens` for the combined figure. The other field, `context_management`, can be null and describes any context management applied to the message.